A small studio's code-review bot, built on the Claude API, takes too long per pull request. The only idea on the table is switching models.

There are five ways to shorten such a task:

- **Fewer calls**, since each call pays its own wait before the response starts.
- **A shorter time to first token**, which is that wait: a model-dependent floor plus reading the uncached part of the prompt.
- **Fewer output tokens**, counting thinking whether or not it is displayed.
- **Faster output**, meaning more tokens per second between first token and last.
- **Less time outside the model**, such as tool execution, the network, queues and retries.

The studio should work out which of these holds most of the bot's time and start there. A change counts as a win only once measurement shows the wait fell and the project's eval shows review quality held.